After a successful demo, an infrastructure director wanted to know when a whole system could leave the company's own server room for good. In the example timeline of Anthropic's Code Modernization Playbook, weeks 5-8 are when the team completes its first full system migration from on-premise servers to cloud. AI agents take on several jobs in this phase: translating code while preserving exact business logic, generating comprehensive test suites that cover edge cases found in production data, creating API wrappers for a gradual transition, and producing documentation that explains every transformation decision. The milestone the director asked about comes at the end. By week 8, the example plan calls for production cutover, with the legacy system decommissioned.